"Where is this behavior even set?" asks a developer at a museum network, after seeing Claude act in a Slack channel that nobody remembers configuring. He had assumed each channel was a standalone record.

Claude Tag, which is Claude working as a teammate in Slack, keeps settings at three levels. The top level is the organization's Slack defaults, held in claude.ai. Each Slack workspace inherits from those defaults, and each Slack channel inherits from its workspace. A channel with nothing stored can still get behavior from above.

Inheritance is not one blanket rule: every setting has its own. The developer should look at all three levels and at the rule for the setting in question. The Claude Tag API, in beta for Claude Enterprise organizations only, changes and audits the workspace and channel settings.